One order in Rafael's printable wall art shop came with a fee far higher than usual, and he traced it to an advertising charge from Etsy. Now he wonders what that charge is costing him and whether he should opt out.

The skill `offsite-ads-check`, part of the Product Pricing for Etsy plugin in the Claude marketplace, addresses the Etsy Offsite Ads fee. It shows what that fee does to the profit of an order, and it explains the 12% and 15% rates. According to the plugin's listing, it is meant for three kinds of question: about Offsite Ads fees, about opting out, and about why a fee on an order is so high.

Rafael has raised all three. After adding the plugin to Claude, he can ask about the expensive order and see its profit with the Offsite Ads fee counted.